**Prerequisites for Zoom Video SDK live transcription**

Zoom Video SDK live transcription, the feature that produces real-time captions of speech, has two prerequisites according to the Windows example in the partner-built Zoom plugin (Anthropic's knowledge-work-plugins repository). One concerns the session: live transcription must be enabled for it. The other concerns the account: a valid Zoom account with the transcription feature is required.